Pattern 23 in the math-olympiad plugin's verifier_patterns.md, "Formula's scope never stated", asks whether an identity was proved in general or for a special case that was silently generalized. Its worked example is the identity "κ₄ = 3d − 1". That formula was derived for 2-piece Cantor sets, yet the faulty proof applies it to an m-piece set. The file says the real formula for the m-piece case involves additive energy and can differ by a constant factor, so the transfer is an error.